A build engineer designing an agent-driven port must decide whether each agent should check that its code builds after every pass or leave that for later.

Anthropic's July 16, 2026 article on code migrations with Claude Code calls the compiler's position an important design decision in step 3 (translate everything), and its two examples turned on speed. Mike Krieger ran the TypeScript compiler inside every loop, because it checks a unit in seconds. Jarred Sumner, porting Bun to Rust, banned the compiler from the loop entirely and deferred it to step 4, because cargo takes minutes.

Steps 4, 5 and 6 (compile, run, and match behavior) share the same loop architecture and need progressively less human judgment. Depending on the language and size of the migration, step 4 may often dissolve into step 3.